A developer's website deployment helper freezes on its very first command. His Python code keeps a shell running for Claude's bash tool (`bash_20250124`) and reads until the output ends, but that moment never comes.

A pipe connected to a process that is still alive never signals end-of-file. The remedy is a sentinel, a marker line printed after each command. Generate a new one for every call, write the command followed by an `echo` of the marker, flush, and collect lines until the marker appears. Here `process` is the long-lived bash process from `subprocess.Popen`, with piped stdin and stdout and `text=True`:

```python
import uuid

def execute_command(process, command):
    sentinel = f"__CLAUDE_BASH_DONE_{uuid.uuid4().hex}__"
    process.stdin.write(f"{command}\necho {sentinel}\n")
    process.stdin.flush()

    output = []
    for line in process.stdout:
        if sentinel in line:
            break
        output.append(line)
    return "".join(output)
```

The returned string is that command's output, ready for a `tool_result`.